**Hunting for the API keys that send the most input that isn't cached. The report seems sorted by something else, though?**

It's sorted by `total_tokens`, which is what `GET /v1/organizations/analytics/usage` uses when `order_by` is missing. This endpoint of the beta Usage and Cost Analytics API reports token counts by type, and you can rank on the type you care about:

```
GET /v1/organizations/analytics/usage?starting_at=2026-09-01T00:00:00Z&ending_at=2026-10-01T00:00:00Z&group_by[]=api_key_id&order_by=uncached_input_tokens
```

The `api_key_id` dimension applies only to Claude Console organizations. Other choices for `order_by` are `output_tokens`, `requests`, and `time`. Don't carry these over blindly to `GET /v1/organizations/analytics/cost`: that endpoint accepts `amount`, `list_amount`, or `time`, and `requests` isn't on its list.